Which value should the server expect as the intended recipient of incoming tokens? A backend developer is writing that check for her company's token service, and she needs an exact string to compare against before Claude starts calling it from Slack.

In Claude Tag's federated agent access, this value is the token audience, and it depends on how the authorization server was connected. If the administrator entered the server's issuer identifier, the audience is that identifier as entered. The issuer identifier must be an HTTPS URL on the same host as the token endpoint and must follow the same address rules. If the issuer identifier was left empty, the audience is exactly the token endpoint URL, for example `https://auth.example.com/oauth2/token`.

The audience can't be changed after the server is connected, so she and the administrator should agree on the value before connecting.